**Q: If someone has our connector from the Claude directory and then installs our plugin as well, won't Claude end up with every tool twice?**

No, Claude sees a single set of tools. A Claude plugin references a remote MCP server by its URL, and your directory connector points at that same server. Because both lead to one place, a user who has the directory connector and the plugin installed together doesn't get duplicates. What the plugin contributes on top of the connector is the rest of its package, such as skills that teach Claude how to use your product.